Ray owns a heating and cooling business. Told that 640 units need ordering, he still cannot judge whether his bank balance can take it this week.

The inventory-planner skill in Anthropic's Small Business plugin tells Claude to state the dollar total of the proposed purchase orders (POs) before asking whether to draft them. The skill's reasoning is that the owner is deciding about cash, and units alone do not tell them what they need to know. Its example prompt reads:

> Ferguson: 8 items, 640 units, USD 4,180. Watsco: 3 items, USD 2,290.
> Total USD 6,470 across two POs. Draft them?

Each vendor's amount appears first, then the combined total, and the question comes last. Ray therefore sees the cost before he is asked for a yes.